A physiotherapist has a clinic website that few people find through search engines. She does not know which phrases patients type, and she has little time to write articles between appointments.

Her problem falls under SEO, or search engine optimization, which is one of the areas handled by Helena by Enrich Labs, a plugin that connects Claude to an autonomous AI marketing agent. For SEO, Helena researches keywords, and it drafts or publishes two kinds of content: blog posts and landing pages.

Because drafting and publishing are both offered, she can ask in the chat for keyword research on knee rehabilitation, then for a draft blog post to read over, or for a landing page to be published. Helena does this with the brand and integrations already connected to her Enrich Labs account.